**Swapping Docker for another launcher**

Any sandbox launcher can start the per-session container in self-hosted Claude Managed Agents (beta), as long as the environment key and your API key never go in. For a claimed item `work` from the Python SDK poller, forward these five:

| Variable | Value |
| --- | --- |
| `ANTHROPIC_ENVIRONMENT_ID` | From the host's environment |
| `ANTHROPIC_WORK_ID` | `work.id` |
| `ANTHROPIC_SESSION_ID` | `work.data.id` |
| `ANTHROPIC_WORK_SECRET` | `work.secret` |
| `ANTHROPIC_BASE_URL` | Only when set on the host |

With Docker, that means one `-e` flag per name on `docker run --rm --detach`, which Python can run through `asyncio.create_subprocess_exec`.